A data journalist, Amara, has a single file called `server.js` that serves her interactive charts. She launches it with `node server.js --verbose` and has no package manager script for it. She was about to write one only so that Claude could show the charts.

She doesn't need it. In the Claude Desktop Code tab, the preview configuration file `.claude/launch.json` has a `program` field for standalone scripts that run directly with `node`. It takes the place of `runtimeExecutable`, which suits package manager commands. Setting `"program": "server.js"` runs `node server.js`, and `args` supplies additional flags:

```json
{
  "version": "0.0.1",
  "configurations": [
    {
      "name": "server",
      "program": "server.js",
      "args": ["--verbose"],
      "port": 4000
    }
  ]
}
```

The `args` field is used only when `program` is set.